A bakery owner has just linked her online store, her company cards and her payroll service to Claude, and she worries that her accountant will get an unfamiliar month-end report.

She uses the month-end-prep skill in Anthropic's Small Business plugin, published in the knowledge-work-plugins repository. Connecting more sources, such as a different ledger, Shopify, Ramp, Expensify or payroll, adds systems to reconcile and leaves the procedure alone. The skill's reference puts it as "More systems reconciled. Same close sequence, same packet."

Five things stay as they were:

- the reconcile sequence
- the P&L (profit and loss) narrative
- the format of the close packet, the document that gets forwarded to accountants and lenders
- duplicate detection
- split-transaction handling

Her accountant therefore receives the packet in the same format, with more systems reconciled behind it. The plugin does not provide financial or tax advice, so she should review the output before use.